An architecture firm's drafting assistant has filled the server's disk, and a session volume has to go. The developer wants to keep its floor-plan files, but the usual copy keeps failing.

On a full disk in self-hosted Claude Managed Agents on Docker Compose, copying through a container doesn't work. On Linux, the files can be read directly from the volume's mount point and written to a different disk. After stopping the session's container and before deleting the volume, run:

```bash
(umask 077 && sudo tar \
  -C "$(docker volume inspect -f '{{.Mountpoint}}' <volume-name>)" \
  -cf - . > <file-on-another-disk>)
```

Fill in the volume's name, which has the form `<project>-ws-<session-id>`, and a file path on another disk. Check and unpack the copy, because removing the volume deletes its files permanently. The copy is optional when nothing in the volume is needed.